Meeting Prep is a feature of Zoom AI Companion, Zoom's AI assistant, that deals with meetings that have not yet happened. Anthropic's Claude analyzes previous communications and uses them to help craft agendas and pose questions for future meetings. Anthropic's case study on Zoom says the feature enhances meeting productivity and could potentially reduce the overall time spent in meetings.